# Naming the status badges on an access events dashboard

An internal dashboard that lists Access Transparency events from the Compliance API's Activity Feed (`GET /v1/compliance/activities`) may show a badge for each row's standing in the transparency log, Anthropic's beta append-only record of those events. The field that drives the badge is `transparency_log_leaf_index`, an integer giving the event's position in the log. An inclusion proof shows that the event sits at that position under a checkpoint, a signed commitment to the log's entries.

**Not applicable.** Use this for any row that is neither `anthropic_access` nor `cmek_preserve`. Other activity types never receive the field.

**Outside the log.** Use this when the index is missing for one of the two recognized reasons. Either the organization was not enrolled at the time (before enrollment, or between an un-enrollment and a re-enrollment), or the event predates the creation of the log. Organizations enrolled before the transparency log was introduced will see this badge on their earlier history. The feed omits the key rather than sending `null`, but the lookup should treat the two alike, as `event.get("transparency_log_leaf_index") is None` does in Python.

**Unexpected.** Use this when the index is missing although the event is dated after log creation and inside an enrolled period.

**Indexed, unverified.** Use this when an index is present and no proof has been checked. Avoid the word "committed" here, because the index only points at a position.

**Verified.** Use this after inclusion has been verified.

**Escalate.** Use this when an index is present and its inclusion proof still cannot be fetched long after a covering checkpoint should have been published.